**How to cache a tool loop that contains thinking blocks**

These steps apply to an agent on the Claude API that uses prompt caching, where `cache_control` marks a breakpoint and the content before it is cached, together with thinking blocks that hold Claude's reasoning.

**1. Put the breakpoint after the thinking, never on it.** Thinking blocks don't accept `cache_control`. They enter the cache as part of whatever precedes a later breakpoint, such as one on a tool result:

```text
User:      What's the weather in Paris?
Assistant: [thinking] [tool_use]
User:      [tool_result, cache breakpoint]
```

**2. Expect the cache write on the tool-result request.** The history, thinking blocks included, is cached at the moment the request carrying the tool results is sent.

**3. Include thinking in input estimates.** When cached thinking blocks are read, they are counted as input tokens, although you won't see their content again.

**4. Find the first block that might disappear.** If a thinking block is dropped or cleared, the tools and system prompt remain cached, while messages miss starting at that block. The earlier the block sits, the more history follows it. Interleaved thinking places blocks between tool calls, which means a strip or a drop can invalidate a larger share of the cache.

**5. Match the cache duration to the task.** A task with long thinking can run past the 5-minute cache. Choose the 1-hour cache duration for such work so that hits continue across it.